Bulk changes to event guests have their own set of tools in one connector for Claude. Grouping is named in the pair `bulk_group_guests` and `bulk_ungroup_guests`, and tagging in the pair `bulk_tag_guests` and `bulk_untag_guests`. Updates appear as `bulk_update_import_contacts` and `bulk_update_plus_one_allowance`. These six tools are listed for the RSVPify connector in the Claude marketplace, which runs event operations in RSVPify.